**Dev server won't start inside the Claude Code sandbox on macOS. Which setting, and what am I exposing?**

Turn on `sandbox.network.allowLocalBinding`, a Boolean that defaults to `false`:

```json
{
  "sandbox": {
    "network": {
      "allowLocalBinding": true
    }
  }
}
```

With `true`, sandboxed commands on macOS can listen on any local address and connect to any port on localhost. Two exposures follow. A command that listens on a non-loopback address accepts connections from other machines. And a localhost service with no authentication, such as a debugger, can act for the command outside the sandbox. The key has no effect on Linux or WSL2. Any settings file accepts it, with limits on project and local settings.